While reading a colleague's debugging log for a parcel-locker support agent, a new hire finds two similar-looking identifiers, one beginning `mem_` and one beginning `memver_`. The colleague used the second kind to work out when the agent's troubleshooting notes went wrong.

Both belong to memory stores in Claude Managed Agents (beta), which are workspace-scoped persistent memory that survives across sessions. A `mem_...` ID names a memory, a text document inside a store. A `memver_...` ID names a memory version, an immutable snapshot taken per mutation. Versions are what a developer uses to audit memory changes and roll them back.

```
GET /v1/memory_stores/{memory_store_id}/memory_versions
GET /v1/memory_stores/{memory_store_id}/memory_versions/{version_id}
```

The first request lists versions newest-first, and the second returns one version with its full `content`. Memory store requests use `anthropic-beta: agent-memory-2026-07-22`. Sending `managed-agents-2026-04-01` along with it returns a 400.